# Troubleshooting: a Code session over SSH in Claude Desktop on 3P can't sign in to AWS

These checks cover Code sessions in Claude Desktop on 3P (third-party inference) that run over SSH and sign in with AWS profiles. They don't apply to the Bedrock Mantle provider, which uses a bearer token and ignores `inferenceBedrockSso*`, `inferenceBedrockProfile` and `inferenceBedrockAwsDir`.

**Is in-app AWS sign-in configured with the `inferenceBedrockSso*` keys?** On a Linux or macOS host, the session needs a host profile that uses the configured account and role. The user runs `aws configure sso --use-device-code` on the host to create it, and no browser is needed there.

**Is `inferenceBedrockProfile` set?** The session signs in with the Linux or macOS host's profile of that name. Confirm that this user has the profile on this host, since each user needs it on each host. Limit it to inference access, because the `aws` commands that Claude runs there use the same profile. If `claudeCodeProcessWrapperEnabled` is on, the host's launcher leads.

**Is `inferenceBedrockProfile` unset?** The `default` profile is used, except that it is never taken from `~/.aws`. For that folder a launcher is required.

**Where does `inferenceBedrockAwsDir` point?** This key names the folder of AWS config and credentials files. The session looks for the same folder under the user's home folder on the host. When the folder lies outside the home folder on the local computer, a launcher is required.

**What is in the folder?** The AWS files should be regular files rather than links, and they should have a folder to themselves. A `credential_process` program belongs in a location that the user cannot write to.